**Which volumes can go after a recovery, and which must stay**

A volume whose sandbox still exists must stay, because its files can't be brought back once it's deleted. During a sandbox chart reinstall in self-hosted Claude Managed Agents, any sandbox removed ahead of the owner-reference update leaves its volume in place. To find those, read `kubectl -n cma get sandboxes`, then look through `kubectl -n cma get pvc` for volumes with no listed sandbox. The ones to delete follow the pattern `workspace-<sandbox-name>`.